**`-32021` (Missing Required Client Capability) in the MCP Tasks Extension**

`-32021` is the JSON-RPC error that servers MUST return to non-declaring clients under SEP-2663, the MCP Tasks Extension proposal created 2026-04-27. A non-declaring client has not included the extension in its per-request capabilities. The error applies when such a client issues `tasks/get`, `tasks/update` or `tasks/cancel`, and when it requests task notifications on `subscriptions/listen`. SEP-2663 is a Final, historical record; the current specification is authoritative. Its example `tools/call` request declares support like this:

```json
"_meta": {
  "io.modelcontextprotocol/clientCapabilities": {
    "extensions": {
      "io.modelcontextprotocol/tasks": {}
    }
  }
}
```